While adapting a Python snippet from a colleague's repository, Samir notices that its tool function looks nearly like his own but describes its inputs in another way. He can't tell whether one of them is wrong.

Two decorators from different SDKs are easy to confuse here, and the import lines settle the question. `@mcp.tool` belongs to the MCP Python SDK and generates the tool's JSON schema from the function signature, using type hints and pydantic `Field` descriptions. Version 1 code of that SDK has the import `from mcp.server.fastmcp import FastMCP`, which fails on version 2. `@tool` belongs to the Claude Agent SDK and expects an explicit `input_schema` argument, in Python either a name-to-type dict like `{"latitude": float}` or a full JSON Schema dict. Samir checks which SDK the snippet imports and follows that SDK's convention.